The permission steps of the AWS KMS **Create key** wizard stay empty when the key is for Claude customer-managed encryption keys (CMEK). At **Define key administrative permissions**, select no key administrators, because the CMEK key policy already gives the AWS account full admin control. At **Define key usage permissions**, select no key users and add nothing under **Other AWS accounts**, because that policy already grants the needed access. At **Edit key policy**, click **Edit** and replace the whole policy with the CMEK key policy.